Claude Platform on AWS lists two APIs for Claude's multilingual support: the Messages API and Managed Agents. Amazon Bedrock and Amazon Bedrock (bedrock-runtime), the other two AWS offerings, list only the Messages API for this capability. Multilingual support is Claude's ability to take input and produce output in many languages. Every API entry across the three AWS offerings has the status Available and applies to all Claude models, so the offerings differ in the APIs listed and not in model coverage.